**Q: Claude Code has quit offering hot reloading, and the mod Claude wrote for me won't load. How can I still run it?**

Load it as a plugin directory in a new session. Claude Code stops asking to enable hot reloading once the question has ended three times without an answer picked, and hot reloading then stays off. You can run the mod in two steps.

First, copy the mod's directory out of the mods folder. Second, start a new session from your shell with `--plugin-dir` pointing to the copy. For a mod copied to `~/mods/git-branch`, the command is:

```bash
claude --plugin-dir ~/mods/git-branch
```

An interactive session started with `--plugin-dir` hot-reloads that plugin directory, and a problem with the mod shows up as a dim line in the transcript.